**Defining a tool and its policy in one dictionary**

One Python dictionary can describe a custom tool's inputs and also say how its calls are checked in Claude Managed Agents (beta). Here the tool requires a ticket ID and a note, and the server evaluates each call:

```python
note_tool = {
    "type": "custom",
    "name": "add_ticket_note",
    "description": "Add an internal note to one support ticket and return the note ID.",
    "input_schema": {
        "type": "object",
        "properties": {"ticket_id": {"type": "string"}, "note": {"type": "string"}},
        "required": ["ticket_id", "note"],
    },
    "permission_policy": {"type": "auto"},
}

agent = client.beta.agents.create(
    name="Support Agent", model="claude-opus-5-6", tools=[note_tool]
)
```

The policy goes beside `input_schema` under the key `permission_policy`, and the dictionary reaches `client.beta.agents.create` as an item of `tools`. Check call outcomes in your application and update the SDK beforehand.